**Q: If I switch Shell command sandbox to On, is every shell command Claude Code runs guaranteed to be sandboxed?**

No. In Claude for Government, **Shell command sandbox** turns Claude Code's sandbox on or off, and its default is **Left to the device**. **On** takes effect in the command-line tool on macOS, Linux, and WSL devices that can run the sandbox. There it holds sandboxed shell commands to **Allowed network hosts**, the list of hostnames that tools may reach. On a device that cannot run the sandbox, shell commands can run outside it. The setting sits in the Claude Code category of the **Config** page, which appears during early access once your agency has access.